A bill line of $50 USD corresponds to 5,000 completed searches on the Claude API, because the rate is $10 USD for every 1,000. That figure is only one of two components. The content that those searches generate costs tokens at the standard prices, in addition to the search fee. Both parts together make up the price of the web search tool, the feature that lets Claude pull in real-time web content with citations.